A freelance data scientist trains models on a rented server. A 40 MiB slide deck won't download from his session's folder, so he has been copying big files over in a separate terminal.

He applied his Claude Desktop configuration himself, so he can change the rule in the app. In Claude Desktop 5.11492.0 or later, `remoteFileDownloads` appears under **Code surface** in the in-app configuration window while Code is enabled. The key covers downloads from SSH hosts and WSL Code sessions. His current value, `limited`, caps `.pptx` files at 25 MiB. Choosing `all` allows files of any size, although Claude Desktop still refuses a fixed list of types such as `.exe` and `.jar`.

If his device had a profile of only app-behavior keys holding `remoteFileDownloads`, that profile's value would take precedence over his choice.